The `exercise` script of the Browser Toolset Quickstart (anthropics/claude-quickstarts) needs no API key. It serves a small page on localhost, launches the driver with a policy admitting only that page, sends the calls a model would send through the tool runner's entry point, and prints each `tool_result` as the model would see it. It answers `navigate`, `read_page`, a `left_click` on a `ref_N` and `get_page_text`. It refuses two calls with `is_error`: a `navigate` to the same page by `127.0.0.1` and a `wait` longer than 30 seconds. Any other outcome makes it exit non-zero.

```bash
python exercise.py        # Python
npm run exercise          # TypeScript
```